**Q: I'm new to this. If I connect an AI agent to the Microsoft Learn MCP Server, what can the agent actually do with it? Can it read a whole page, or only run searches?**

It can do both. The Microsoft Learn MCP Server gives a client, meaning the AI agent connected to it, three abilities. The client can search through Microsoft's documentation, it can fetch a complete article, and it can search through code samples. Fetching is what covers your question about whole pages, since it retrieves the full article. An agent helping with a development task could, for example, search the documentation for a topic, fetch an article in full, and then search the code samples on the same topic. These abilities are described in the Microsoft Learn plugin's listing in the Claude marketplace.